Hannah administers Claude for a media company that uses it through Google Cloud, Anthropic managed. She has to put a workspace on a telemetry destination's list and already works with gcloud in her shell every day.

On Google Cloud (Anthropic managed), the Add a Telemetry Destination Workspace call is an empty POST to `claude.googleapis.com`, authorized with an access token that gcloud prints:

```bash
curl https://claude.googleapis.com/v1/projects/$ANTHROPIC_GOOGLE_CLOUD_PROJECT/locations/global/claudeOrganization/invoke/v1/organizations/telemetry_destinations/$DESTINATION_ID/workspaces/$WORKSPACE_ID \
    -X POST \
    -H 'Content-Length: 0' \
    -H 'anthropic-version: 2026-10-21' \
    -H "Authorization: Bearer $(gcloud auth application-default print-access-token)"
```

The URL carries her project in `$ANTHROPIC_GOOGLE_CLOUD_PROJECT`, uses the `global` location, and continues after `claudeOrganization/invoke` with the endpoint's own path. Hannah supplies the destination's `tdst_...` ID and the workspace's `wrkspc_...` ID, and the command substitution places the token in the `Authorization` header.